**Q: We have Claude Tag in a lot of Slack channels, and I really don't want to add a Google Cloud IAM grant for each one. Can a single grant cover all of them?**

One grant can cover every agent in your organization (an agent is Claude's identity in one Slack channel). First, on the workload identity provider in your pool, add the attribute mapping `attribute.org` = `assertion.tenant`. The token's `tenant` claim holds your organization ID. Then grant the role to this principal set:

```text
principalSet://iam.googleapis.com/projects/123456789/locations/global/workloadIdentityPools/claude/attribute.org/<your organization ID>
```

Replace `123456789` with your project number, `claude` with your pool ID, and the placeholder with your organization ID, which appears between `/org/` and `/agent/` in the **Subject prefix** shown in Claude's admin settings. Grant only what Claude needs.